Resumable Messages is provided as a beta feature under the customer's agreement with Anthropic, such as the Commercial Terms of Service, and under the Beta Services section of the Service Specific Terms. Its header is `resumption-2026-10-08`. The beta covers the Claude API, Amazon Bedrock apart from AWS GovCloud, Claude Platform on AWS, Claude Models on Google Cloud in both Anthropic managed and Google managed forms, and Microsoft Foundry. Cloud platform requests need the beta header too.